The 5.1 and 5 versions of Claude Fable and Claude Mythos match on four of their five rates, given in USD per million tokens (MTok): $10 for base input, $12.50 for 5-minute cache writes, $20 for 1-hour cache writes and $50 for output. They part ways on cache hits and refreshes, the price of reading a prefix from the prompt cache. Claude Fable 5.1 and Claude Mythos 5.1 charge $0.25 / MTok, whereas Claude Fable 5 and Claude Mythos 5 charge $1 / MTok. Both Mythos models are limited availability.